The fresh pass is the seventh and last stage of a measured Claude API latency search, the staged comparison of latency changes on an eval. It re-runs both chosen results: the best at no more than today's cost and the best within the cost limit. The numbers from this pass are the ones reported, and the user makes the decision based on them.